**If a reviewer overrides the AI's recommendation in the prior-auth skill, the original just gets replaced and lost, doesn't it?**

No, the original recommendation is recorded next to the new decision. In the Decision & Notification subskill of Anthropic's Prior Authorization Review Skill (repository anthropics/healthcare), a reviewer who overrides selects a new decision (APPROVE/DENY/PEND) and provides a reason. The override is then documented in an `override_info` record:

```python
override_info = {
    "override_applied": True,
    "original_recommendation": "[original]",
    "final_decision": "[new]",
    "override_reason": "[reason]",
    "override_date": datetime.now().isoformat()
}
```

The record flags that an override happened, keeps both `original_recommendation` and `final_decision`, stores the reviewer's reason in `override_reason`, and timestamps the change in `override_date` using `datetime.now().isoformat()`.